**I work in a company legal department in Tokyo and we already use Claude. Can I just add Legal Brain Agent and start searching for free, or is there a catch?**

It is not free to use. The Legal Brain Agent MCP server requires a paid contract for LegalBrain エージェント (Legal Brain Agent); its Claude marketplace listing states this in Japanese: 「※ご利用には、LegalBrain エージェントのご契約(有料)が必要です。」 You do fit the intended audience, since the server is meant for lawyers and corporate legal professionals. With the paid contract in place, it lets you reach what the listing calls "Japan's top legal database" directly from Claude.